**Managed Agents: two homes for the effort level**

Claude Managed Agents takes its effort level, the setting for how many tokens Claude spends on a response, from the `effort` field of the agent's model object or from the model override of a session. The feature is always on. If neither location supplies a value, a default level applies. That default deserves attention, since for some models it is not the level the Messages API would use when `output_config.effort` is omitted.